**Q: If I start a Claude Code cloud session from my ARM laptop with `claude --cloud`, does the cloud machine mirror my OS and chip?**

No. In an Anthropic-hosted cloud environment, each session gets a fresh virtual machine (VM) running Ubuntu 24.04 on x86_64, whatever operating system and CPU architecture your own computer has. The VM comes with your repository cloned and common toolchains pre-installed.

The exception is a self-hosted environment. Sessions that your organization routes there run on your own runners, and the available tools are the ones your runner image provides.

Cloud sessions are available on Pro, Max, Ultra and Team plans, and for Enterprise users with a seat that includes Claude Code.